**More detail than "launch" or "button"**

An agency builds apps for several clients, and its operations manager, Ngozi, wants to know which app Claude launches most often in Claude Desktop's iOS Simulator. Knowing only that a launch happened doesn't help her.

Claude Code's OpenTelemetry event `claude_code.host.mobile_simulator.action` (Claude Code v2.1.213 or later) adds attributes that depend on the value of `sdk_host.action`. They include:

- `sdk_host.bundle_id` on `launch` calls: the app's bundle identifier, or `"invalid"` when it fails validation
- `sdk_host.button_name` on `button` calls: the hardware button that the call named, such as `"HOME"`
- `sdk_host.text_length` on `text` calls: the length of the text that the call asked to type
- `sdk_host.point_count` on `touch_path` and `touch2_path` calls: the number of gesture samples

Ngozi filters for `launch`, groups by `sdk_host.bundle_id`, and sets the `"invalid"` rows aside.